Each dawn, a surf school publishes a conditions bulletin, and its chat assistant passes the PDF to Claude. Yesterday's bulletin is useless, and the developer is tired of tracking which ones to retire.

A temporary upload through Claude Platform's Files API handles this. With the TypeScript SDK (0.119.0 or later, no beta header), the expiry sits beside the file:

```typescript
const temporary = await client.files.upload({
  file: await toFile(fs.createReadStream("report.pdf"), undefined, {
    type: "application/pdf",
  }),
  expires_in_seconds: 86400,
});
console.log(`Expires at: ${temporary.expires_at}`);
```

The value 86400 is 24 hours, counted from the upload and fixed from then on, and `temporary.expires_at` shows when the file expires. Any message that references an expired file fails, so the assistant must switch to the new bulletin's ID in time. Expiry is not a guaranteed-deletion control, and the Files API is unavailable on Amazon Bedrock and Google Vertex AI.